`/corporate-legal:cold-start-interview`, the setup command of the corporate-legal plugin in Anthropic's claude-for-legal repository, handles a paused configuration when it is run again. Its skill tells Claude to greet the user with: "Welcome back. You paused at [section]. Your earlier answers are saved. Pick up where we left off, or start over?" Questions the user has already answered are not to be asked a second time.